spiffe-helper leaves an Idira Secure Workload Access JWT-SVID (identity token for Claude API Workload Identity Federation) in the file at `$ANTHROPIC_IDENTITY_TOKEN_FILE`, and one `jq` filter reads it. The filter selects the payload segment, swaps base64url characters for base64 ones, decodes and parses the JSON, then prints four fields. Run it where the workload runs, and keep this live credential out of web-based decoders.

```bash
jq -rR 'split(".")[1] | gsub("-";"+") | gsub("_";"/") | @base64d | fromjson | {iss, sub, aud, lifetime: (.exp - .iat)}' "$ANTHROPIC_IDENTITY_TOKEN_FILE"
```